Rashid builds investor updates at a payments startup. The general design guidance he saved in Claude improves his slides overall, but the charts still feel flat and nothing looks like it belongs in financial technology.

He can expand that Claude Skill, the packaged instructions and reference files that Claude consults. Deepening a Skill's vocabulary in specific areas, or adding quality standards and specific examples to its instructions or framework, helps Claude understand the desired output more clearly. Rashid might ask Claude to add techniques for data visualization, covering chart styling, dashboard layouts and ways to make numbers more compelling visually. He can also say that he works in fintech and ask for industry-leading financial design exemplars in the reference library. This requires code execution and file creation to be on in Settings > Capabilities > Skills.